**Top-level effort helps shape the rendered prompt**

The top-level `output_config.effort` value in the Claude Messages API does more than set token spend for a request: it shapes the rendered prompt. Altering it from one request to the next can therefore invalidate prefixes cached during earlier turns. Where a long session relies on prompt caching and the model lacks per-message effort, the level should be selected when the session begins and left unchanged afterward.